A newsletter editor, Beatrix, wants a helper that receives a paragraph and returns it in Portuguese. It looks nothing up and changes nothing outside the conversation. While defining it in Anthropic's Agent SDK workshop (anthropics/agent-sdk-workshop), she reaches the line for tools and wonders what to write when there aren't any.

Her helper is a sub-agent, a specialist the main agent delegates to, described by a Python `AgentDefinition`. The `tools` field names the tools available to it. When a sub-agent can do its whole job from its prompt, that field is an empty list. The workshop's own translator example is set up exactly this way, so Beatrix uses the same line:

```python
tools=[],  # translator works from the prompt, no tools needed
```